The log at a music-licensing startup holds a sign-off event that is newer than the sign-off in today's security results. Its developer must decide between ignoring it and escalating.

In the Security posture daily check on the Claude Platform Compliance API, the answer depends on a neighbor. The case is an `attestation` that is present while the newest stored activity (`attested`, `changed`, `renewed`, or `cleared`) is newer than its `attested_at`. With another activity from almost the same time, the verdict is Expected, because changes made at almost the same time can be stored in either order. With no such second activity, it is Look into: contact Anthropic support, once.

Support is also the step when an `attested`, `changed`, or `renewed` activity's `created_at` equals `attested_at` and `state` is `in_force`, but `status` does not pair with its value. Act on either only when the next run that reads the organization shows it again.